**I remember Claude Code log events often missing trace IDs, so I couldn't match them to spans. Is that still the case with the Agent SDK?**

That limitation applied before Claude Code v2.1.212, when event records emitted outside an active span didn't carry `trace_id` or `span_id`. Now, when `TRACEPARENT` is set for a Claude Agent SDK run, the OTLP event log records emitted during the run carry the same trace context as your application: each record's `trace_id` and `span_id` match your application's trace. That lets you join events to spans in your backend. The SDK sets `TRACEPARENT` automatically when you call `query()` with an OpenTelemetry span active, or you can set it explicitly in `options.env`.